**Slow hooks in `claude -p` or SDK sessions: anything to stop the host treating the turn as hung?**

Claude Code 2.1.323 added a progress heartbeat for this case. While hooks run long in `claude -p` and SDK sessions, Claude Code sends the heartbeat every 30 seconds. Its purpose is to keep a host, meaning the application running the session, such as Claude Desktop, from ending the turn as hung while a hook is still working.

One condition applies: the benefit arrives once the host includes this version of Claude Code. A Claude Desktop build that does not yet include 2.1.323 does not have the heartbeat.